**Troubleshooting: Tagging Claude Tag Returns an Access Message**

**Symptom.** You tag Claude Tag in a channel, and the response is a message about access instead of help with your request.

**Likely cause.** Some organizations restrict Claude Tag to certain roles, and your role may be outside that group.

**What to do.** Ask your admin about your access.

**A separate condition to check: installation.** Claude Tag can join channels in a workspace only after it has been installed in that workspace. Installation and personal access are two different requirements. The first concerns your team's workspace as a whole. The second concerns whether you, in your role, can use Claude Tag in a channel. An organization can have Claude Tag installed and still limit who may use it.

**Why it matters for training.** The Claude Academy course "Introduction to Claude Tag" treats both conditions as prerequisites:

| Item | Status for the course |
|---|---|
| Claude Tag is installed in your team's workspace | Required |
| You have access to Claude Tag in at least one channel | Required |
| You have used Claude in a chat | Helpful, not required |

An access message points to the second row, so raise it with your admin before you start the lessons. The third row never blocks anyone: a learner with no experience of chatting with Claude can take the course as long as the first two rows are met.